**Q: First time doing this, and I made a mess. My MCP tunnel setup for Claude Enterprise went badly, and I think there's now a certificate authority hanging around that nothing uses. Do I get another try?**

You do. A setup for an MCP tunnel in Claude Enterprise can be repaired, and both of your problems are covered. You can run setup again, and you can revoke a CA (certificate authority) that is unused. Revocation as a repair is meant for that unused case, so first make sure the CA really is the leftover one. If the actual trouble turns out to be that setup stored the wrong domain or ID, that has its own fix: you correct the value that setup stored.